**Q: My Managed Agents agent gets `url_not_allowed` from `web_fetch`, and its searches come back thin. I thought `allowed_hosts` only restricted the sandbox?**

Since October 7, 2026, it covers the web tools too. When a Claude Managed Agents cloud environment uses `limited` networking, its `allowed_hosts` list also governs `web_search` and `web_fetch`:

- `web_fetch` hands the agent a `url_not_allowed` error result if the URL's host isn't matched by the list.
- `web_search` leaves out results from unmatched hosts, which would explain thin searches.
- With no hosts listed, neither tool returns a page or a search result.

Add the hosts the agent needs to `allowed_hosts`, keeping in mind that this opens them to the sandbox as well. Environments with `unrestricted` networking, and self-hosted environments, put no such limit on these tools.